Marisol watches the token spending for her nonprofit's small engineering team. One volunteer has begun handing nearly every Claude Code request off to a separate helper, and she wonders whether that is free.

It isn't. Those helpers are subagents, isolated Claude instances that take a task and return only the result, and they carry overhead. Each one spins up its own context, consumes tokens, and adds a layer of indirection between the developer and the work. Anthropic says subagents are worth that cost when context isolation, parallelism, or a fresh perspective actually helps. Marisol can give the volunteer a simple test: delegate when one of those three benefits applies, and otherwise stay in the main conversation.